**User-invocable skills in the Claude Agent SDK**

User-invocable skills are the Claude Agent SDK's fit for running a reusable workflow such as deploy, review, or release. Like other skills, they are markdown files at `.claude/skills/<name>/SKILL.md`, configured through `settingSources` plus the `skills` option on `query()`. If you also pass a `tools` list, include `"Skill"` so that Claude can invoke them. In TypeScript:

```typescript
options: {
  settingSources: ["user", "project"],
  skills: "all"
}
```